**We're moving our contact list into Brevo. I figured the Automations.app contacts skill only lines up the fields and leaves blocklists to me. Correct?**

That undersells it. The brevo-contacts-and-consent skill, part of the Brevo Skills – Automations.app plugin in the Claude marketplace, prepares a Brevo contact import or migration. Checking fields is one part of the job, since the listing says it validates attribute mappings, the matches between your existing contact fields and attributes in Brevo. The listing also says the skill preserves channel consent and blocklists, so both are within its scope as it prepares the import or migration.